# Everyday questions about sessions in the Claude Desktop Code tab

In the Code tab of the Claude Desktop app, each conversation is a session, and several can run in parallel.

**Does a session stop when its context is full?**
No. Claude summarizes the conversation automatically and carries on working. If you'd like to free up context space sooner, type `/compact` to trigger the summary yourself.

**Do I have to watch a session to know when it's done?**
You don't. When a Code session finishes a task and you aren't currently viewing that session, the desktop app sends an OS notification. Sessions that belong to a project are handled differently: you get the project's notifications instead.

**I can't tell my parallel sessions apart. Can I change their names?**
Yes. Open the session you want to rename and click the session title in the title bar.

**A colleague said to hover over a heading for a Group and sort icon, but my sidebar shows a Filter icon. Why?**
You are on the earlier layout, in which a new session shows the environment above the prompt box instead of under it. There, the **Filter** icon in the sidebar's session list is visible without hovering. Click it and arrange the list with **Group by** or **Sort by**.

**Where do archived sessions appear in that earlier layout?**
Click the **Filter** icon, select **Status**, and then select **Archived**.